To keep a staging workspace's safety data apart from production's, a team on Claude Platform or Claude Platform on AWS can select a separate bucket for each workspace in the Claude Console. If those buckets would be in Google Cloud Storage, a conversation with the Anthropic account team comes before any setup, since bucket and workspace counts are limited by Anthropic. This per-workspace choice belongs to customer-owned storage in Enterprise Frontier Safeguards (EFS), currently in beta.